Pinning a plugin marketplace to an exact commit works in Claude Code 2.1.325 for any commit on a branch or tag, provided the full commit ID is given. Anyone with users on earlier versions should know the cost: those clients are unable to clone the pin, and the marketplace no longer loads for them. The commit ID goes in the marketplace `ref`.